**Q: How do I decide where a file's contents belong in a Claude API request? Is there a test?**

Ask whether your user would expect Claude to trust the file, and who controls it.

- **Only you, the operator, control the instruction file:** it can go in a `role: "system"` message, on a model that accepts those. Load it once and append each updated version.
- **Your user expects Claude to follow the file:** it can go in a user message.
- **Your user wouldn't expect Claude to trust it:** send the text only in a `tool_result` block, the block that returns a tool's output. Stored memory is judged the same way.

The last rule starts with the first version of the file, not just later edits. It guards against indirect prompt injection through text that other people can edit.